The fsi-strip-profile skill in Anthropic's anthropics/financial-services repository (investment-banking plugin) explains the coordinate system Claude uses when placing elements on a strip profile, a dense company profile slide. PptxGenJS measures in inches. On a 4:3 slide, x is the horizontal position from the left edge, with 0 at the left and 10 at the right. The y value is the vertical position from the top edge, with 0 at the top and 7.5 at the bottom. Content must stay within bounds, with a 0.3-inch margin on all sides.